# Troubleshooting: Reaching the MCP Inspector v2 Web Backend

The MCP Inspector's web client relies on a Node backend that applies several separate checks. Each symptom below points to a different one.

**Every request returns `403`, even `GET /`.** The backend checks the `Host` header against an allow-list before any route runs. It accepts a loopback name, an IP literal, the bind host, a hostname from `ALLOWED_ORIGINS`, or an entry of `MCP_INSPECTOR_ALLOWED_HOSTS`. Any other `Host` gets `403`. If you use a custom hostname, add it to `MCP_INSPECTOR_ALLOWED_HOSTS`. The check exists so that a DNS-rebinding page cannot load the Inspector's page and read the token.

**The page loads, but a script cannot use `/api/*`.** The page, its static assets and `GET /healthz` need no token. Every `/api/*` route requires the per-launch bearer token in this header:

```
x-mcp-remote-auth: Bearer <token>
```

**curl gets through although it is not in `ALLOWED_ORIGINS`.** This is expected when curl presents the token. The origin allow-list prevents other web pages from driving the backend. A request without an `Origin` header, as sent by curl, a script or any other non-browser client, skips that check entirely. For those clients the token is the real guard.

**The backend refuses to bind `0.0.0.0` or `::`.** The default bind address is `127.0.0.1`. Binding all interfaces, under any equivalent spelling, is rejected unless `DANGEROUSLY_BIND_ALL_INTERFACES=true` is set. One specific address can be bound without the opt-in, since that counts as a single deliberate exposure instead of all of them at once.

**`/healthz` shows almost nothing.** It is meant for container and orchestrator probes and returns only `{"status":"ok"}`.